**Can I run Claude Fable 5.2 on my cloud provider, and do I need approval first?**

*We split workloads between AWS and Azure. Where is Claude Fable 5.2 offered, and is there a waitlist?*

Claude Fable 5.2, whose Claude API model ID is `claude-fable-5-2`, is offered on six platforms:

- the Claude API
- Amazon Bedrock, through the `bedrock-runtime` endpoint
- Claude Platform on AWS
- Claude Models on Google Cloud (Anthropic managed)
- Claude Models on Google Cloud (Google managed)
- Microsoft Foundry

For your setup, that gives you two routes on AWS, Bedrock and Claude Platform on AWS, plus Microsoft Foundry. If you call the Claude API directly, you don't have to get access approval before using Claude Fable 5.2.